An administrator at a company on the Enterprise plan knows that dozens of colleagues use Claude inside Word each day. He searches the Enterprise audit logs for that activity, finds nothing, and suspects that logging is broken.

Nothing is broken. Claude for Word activity is not included in Enterprise audit logs, so that search will come up empty. The place to look is the Compliance API, which is a separate feature from audit logs. For Enterprise organizations that have the Compliance API enabled, Claude for Word sessions are included in it.

If his organization already has the Compliance API enabled, he has no extra work to do for the Word add-in. The coverage requires no additional setup, and the same Compliance Access Keys apply. If it is not enabled, the condition for this coverage is not met, and the audit logs are no substitute.